**I'm new to this. What's the smallest Python program that calls Claude through Claude Platform on AWS?**

Claude Platform on AWS is Anthropic-operated access to Claude through AWS infrastructure, and the Python SDK supports it through the `aws` extra. Install that first:

```bash
pip install -U "anthropic[aws]"
```

Set `AWS_REGION` and `ANTHROPIC_AWS_WORKSPACE_ID` in your environment. The second value is the workspace ID, which routes requests to your Claude workspace. `AnthropicAWS()` reads both when you call it with no arguments, and neither has a default. You also need AWS credentials available, for example through a shared profile. Then send a message:

```python
from anthropic import AnthropicAWS

client = AnthropicAWS()
client.messages.create(
    model="claude-opus-5-6",
    max_tokens=1024,
    messages=[{"role": "user", "content": "Hello"}],
)
```